**Rebuilding the same playlist data for every tweak**

Listeners of a radio station's programming assistant refine their requests in steps: "Show me the top tracks," then "Drop anything played yesterday," then "Sort by length." Each time, the script from Claude Sonnet 5.5 starts from nothing and fetches the play history again.

The assistant relies on programmatic tool calling, the Claude Platform feature in which Claude's code calls tools from a code execution container (tool version `code_execution_20260120` or later). For multiple related requests, the recommended practice is to reuse the container, because reuse maintains state between them. The developer should run the follow-up requests in the container that handled the first one, so the earlier work can carry over. Monitoring container IDs across the requests verifies that the reuse is really taking place.